**`WebFetchURLSources` in the Claude Messages API**

`WebFetchURLSources` is an object in the Claude Messages API that sets which sources contribute to the set of URLs that web fetch may fetch. Each of its keys is a tagged variant. The key `user_input` takes `all` or `none`. The two tool filters accept four variants: `all`, `none`, `only` and `except`. With `only`, just the named tools' results count, while `except` admits every result apart from those of the named tools. Any tool that a filter names must be declared in the same request's `tools[]`.